A prompt can look wasteful and still account for little of what a Claude-powered app spends. Reading the text reveals its flaws, while running and measuring shows whether fixing them changes the bill. Anyone searching for lower cost with an eval should keep these two questions apart and avoid presuming that the prompt drives cost. The reading half is the Step 1 prompt audit, and its findings need a measured run before they count as savings.